The automated sync feature of Argo CD, or of a comparable tool that manages your deployment, works against a database swap of self-hosted Claude Managed Agents on Kubernetes. While it's on, it can revert the changes you make and bring back the components you stop. Disable it before you begin the swap. Two conditions must both hold before you enable it again: everything is running once more, and the source that the tool deploys from matches what you actually deployed.